The `microsoft-campaign-build` skill, part of the Claude marketplace plugin Microsoft Ads Skills by PaidSync.ai, turns a short brief into a plan for a complete Search campaign on Microsoft Advertising (Bing Ads). Items in the plan include the conversion goal, the budget and bid strategy, locations and location intent, networks, and ad groups organized by theme.